The desktop extension submission form is the route for developers who want a desktop extension listed in the directory. A desktop extension is a local MCP (Model Context Protocol) server for Claude Desktop. The form is not the route for plugins or remote connectors. Developers submitting either of those use the developer portal.